**Question:** Admin Center says "An add-in with this ID already exists" when I upload our Claude Office add-in manifest. What's the fix?

**Answer:** Open `manifest.xml` and replace the text inside the `<Id>` element with a fresh UUID (a universally unique identifier). The conflict arises because the template that the claude-for-msft-365-install plugin builds from carries the ID of the marketplace install. The error can appear in Microsoft 365 Admin Center even though the file passed validation. Once you have edited the ID, validate the file again:

```bash
npx --yes office-addin-manifest validate manifest.xml
```